`claude-opus-5-6` is the model ID for Claude Opus 5.6, the model that most workloads on Claude Platform start with. Anthropic built it for long-running agentic coding and knowledge work. It is the suggested first choice for complex agentic coding and enterprise work, a category that includes autonomous coding agents running for multiple hours, large-scale refactoring, complex systems engineering, vision-heavy workflows, and computer use.